The `/ip-legal:portfolio` skill in Anthropic's claude-for-legal repository uses the label `unknown` for an asset that lacks the dates needed to compute its deadlines, such as a patent with no grant date or a trademark with no registration date. In that case the skill tells Claude to leave the asset's `next_deadlines` list empty, put a note in its `notes` field, and list it as `unknown` in the initialisation summary.